A team that wants to use `search_result` blocks, which pass its own documents to Claude with source attribution, in both Managed Agents and the Messages API has three platforms to choose from. On each of them the feature covers all Claude models under either API. Those platforms are Claude Platform on AWS, Claude Models on Google Cloud (Anthropic managed), and the Claude API itself.